**The federation rule's audience**

The audience on an operator service account's federation rule affects how many JWTs a Linked billing back end needs. In this Claude Platform beta feature, the rule lets the back end call the Claude API as the account that bills linked customers. If you leave the rule's audience blank, it usually differs from the OAuth app's **Expected audience**, the `aud` value required in client assertions sent to `auth.claude.com`. The back end then needs two JWTs.